`ANTHROPIC_API_KEY`, `ANTHROPIC_AUTH_TOKEN` and `ANTHROPIC_PROFILE` each outrank the Claude Platform on AWS settings in the Anthropic CLI (`ant` 1.42.0 or later), so they must be unset for AWS to be used. The same holds for the `--profile` flag, Workload Identity Federation variables, `ANTHROPIC_GOOGLE_CLOUD_PROJECT`, `ANTHROPIC_GOOGLE_CLOUD_WORKSPACE_ID` and `ANTHROPIC_GOOGLE_CLOUD_LOCATION`. After clearing them, verify that AWS is the active credential.

```sh
unset ANTHROPIC_API_KEY ANTHROPIC_AUTH_TOKEN ANTHROPIC_PROFILE
ant auth status
```